Thiago, a developer supporting an online electronics shop, watches what the shop's AI sessions cost. Before connecting the shop's Bling account to Claude, he asks whether the integration was built with that cost in mind and how many commands it brings along.

The listing for Bling MCP, the Claude marketplace plugin for Bling, speaks to this under the heading Token-Efficient Design. Tokens are the units of text that an AI model processes in a session. According to the listing, the plugin features a curated set of 49 targeted commands, designed to minimize token usage and keep AI sessions cost-effective.

For Thiago, the figure to note is 49. The efficiency is the listing's own claim about the design goal. Tool names shown on the listing include `getProduct`, `getStockBalance`, `getSalesOrder` and `listAccountPayables`.